A hotel booking company exposes its reservation tools through an MCP server, and the address picks the property with a query string: `https://mcp.example.com/rooms?hotel=12`. A developer wants the concierge agent, which runs on self-hosted Claude Managed Agents, to get its own OAuth access token for that server.

Workload authorization grants, a beta feature in which the self-hosted server signs a token identifying the agent and trades it at an authorization server, provide that access token. They place two requirements on the MCP server. It must use the streamable HTTP transport, and it must be at an `https` URL with no query and no `%`.

The hotel's address fails because of `?hotel=12`. A URL with a percent-encoded character such as `%20` fails too, as does a plain `http` URL. The MCP server's owner needs to serve it at an address shaped like `https://mcp.example.com/rooms`.